# How Claude Managed Agents names and groups its events

Claude Managed Agents is a beta product, enabled by the beta header `managed-agents-2026-04-01`. The beta is offered on the Claude API, Amazon Bedrock, Claude Platform on AWS, and Claude Models on Google Cloud (Anthropic managed). An application follows a session through events, and each persisted event has a type string of the form `{domain}.{action}`. In `user.message`, the domain is `user` and the action is `message`. Event deltas, which exist only on the stream, are the exception to this pattern. Webhooks have a separate list of types, and some names differ: the stream's `session.status_idle` corresponds to `session.status_idled` among webhooks.

User events carry input. A `user.message` holds text, image, or document content. A `user.define_outcome` gives the agent an outcome to work toward. A `user.interrupt` stops a running agent without ending any workflow run.

Agent events report what the agent does. Response content blocks arrive in `agent.message`. The `agent.thinking` event only shows that extended thinking is making forward progress, and it contains none of the thinking itself. When conversation history is compacted to fit the context window, `agent.thread_context_compacted` appears.

Four session events describe status:

| Type | Meaning |
| --- | --- |
| `session.status_running` | The agent is actively processing. |
| `session.status_idle` | The task is finished, the agent awaits input, and `stop_reason` says why it stopped. |
| `session.status_rescheduled` | A transient error occurred and the session retries automatically. |
| `session.status_terminated` | An unrecoverable error or archiving ended the session. |